# Questions and Answers for Signers of the k12-teacher-skills CLA

These answers come from the Individual Contributor License Agreement v2.2 for k12-teacher-skills, a project of Anthropic, PBC. A "Contribution" is original work intentionally submitted for inclusion in, or documentation of, Anthropic's products.

**Can I still use my own work elsewhere?**
Yes. The agreement states that your rights to use your own Contributions for any other purpose are unchanged. It describes itself as protection for you as a Contributor and also for Anthropic and its users.

**What may Anthropic do with my Contribution under copyright?**
Section 2 lets Anthropic, and the recipients of software that it distributes, reproduce your Contributions, prepare derivative works of them, publicly display and publicly perform them, sublicense them and distribute them, and the grant extends to such derivative works.

**Can I withdraw that copyright license or charge for it?**
No. It is perpetual and irrevocable, and it is also no-charge and royalty-free. The license is worldwide and non-exclusive.

**Does the agreement cover only what I submit today?**
It covers both present and future Contributions that you submit to Anthropic.

**What does Anthropic promise in return?**
It shall not use your Contributions in a manner contrary to the public benefit, or inconsistent with the Anthropic bylaws in effect when the Contribution was made.

**What do I vouch for about authorship?**
By section 5, you represent that every Contribution is your original creation. You further represent that your submissions give complete details of any third-party license or other restriction associated with any part of them, to the extent that you are personally aware of it. Related patents and trademarks are named as examples. For work submitted on behalf of others, section 5 points to section 7.